Omar asked Claude Code to start a long build in the background and to send a helper off to survey his logging code. While both were busy, he copied the conversation to explore another design. Later he returned to the first conversation, looked for the build results, and found nothing.

The work was not lost. Omar ran `/branch`, which copies the transcript and switches the running Claude Code process to write to that copy. Background Bash commands (his build) and background subagents (his helper) that are in flight at that moment carry on without interruption. Their output lands in the new branch he was switched into, and the original session does not receive it.

To read the results, Omar goes back to the branch. He runs `/resume` and picks it from the session picker, where a branch appears as its own row, or passes the branch's name or ID to `/resume`.